**I'm building a session picker UI. Which bits of session metadata can I count on always being there?**

In the TypeScript Agent SDK, `listSessions()` returns `SDKSessionInfo` objects, and three of their fields are never typed as `undefined`. The first is `sessionId`, a string holding the session's unique identifier, which is a UUID. The second is `summary`, a string meant as the display title; it holds a custom title, the most recent prompt, an auto-generated summary, or the first prompt. The third is `lastModified`, a number giving the last modified time in milliseconds since epoch.

For a picker, those three supply a key, a label and a timestamp for every row. All the remaining fields of `SDKSessionInfo` can be `undefined`, so check them before you display them.